**When the search backend is down or has no match**

Search backends time out, and some queries match nothing. A custom tool on the Claude API that usually supplies `search_result` blocks (citable passages) should handle both cases without raising an error. It puts a short description of what happened into the `tool_result` as a plain `text` block, with no search results beside it. Claude, on any model, then tells the user that the search came up empty, and the exchange carries on.

```json
{
  "type": "tool_result",
  "tool_use_id": "toolu_01A09q90qw90lq917835lq9",
  "content": [{ "type": "text", "text": "The search failed. No results are available." }]
}
```